Every quarter, the IT lead at a film post-production house wants a snapshot of who is in the company's Claude Enterprise (claude.ai) organization: people, invitations, teams, team rosters and role definitions. The developer writing the exporter started collecting separate read permissions for people and for teams, and wants a simpler setup that cannot change anything.

An Enterprise Admin API key with the `read:org_audit` scope fits. This scope is read-only, and it can call every user management `GET` endpoint in the Admin API. One key therefore covers the whole snapshot:

```text
GET /v1/organizations/users
GET /v1/organizations/invites
GET /v1/organizations/rbac_groups
GET /v1/organizations/rbac_groups/{rbac_group_id}/members
GET /v1/organizations/rbac_roles
```

The single-item reads, such as `GET /v1/organizations/rbac_roles/{rbac_role_id}/permissions`, are covered as well. The alternative is combining `read:members` with `read:rbac_groups`. Any `POST` or `DELETE` call still needs the matching write scope.